**Code review: the transcript write statement in the EFS S3 template**

This statement comes from the policy of the transcripts role (`anthropic-efs-${RoleDigest}-transcripts`) in the CloudFormation template for a customer-held Amazon S3 bucket with Enterprise Frontier Safeguards (EFS) on Claude Platform. `RetentionBucket` is the bucket and `RetentionKey` is the stack's KMS key.

```yaml
- Sid: TranscriptsWritesNamingTheKey
  Effect: Allow
  Action: s3:PutObject
  Resource: {"Fn::Sub": "${RetentionBucket.Arn}/transcripts/*"}
  Condition:
    StringEquals:
      aws:SourceIdentity: anthropic-efs-transcripts
      s3:x-amz-server-side-encryption: aws:kms
      s3:x-amz-server-side-encryption-aws-kms-key-id: {"Fn::GetAtt": [RetentionKey, Arn]}
    "Null":
      s3:if-none-match: "false"
```

**Who may write.** The source identity is the name Anthropic gives to a session's job. This grant applies only to sessions named `anthropic-efs-transcripts`. The role's other statements serve two more identities: `anthropic-efs-transcripts-removal` gets `s3:ListBucketVersions` and `s3:DeleteObjectVersion` for `transcripts/`, and `anthropic-efs-transcripts-check` writes, lists and deletes setup probes, confined to `transcripts/test-setup/`.

**Encryption.** The request has to ask for SSE-KMS and identify the stack's key by its full ARN. As a result, each transcript is encrypted under that key.

**No overwriting.** The `Null` condition set to "false" makes the `If-None-Match` header mandatory, and S3 then refuses a write to a name that is already taken.

**What is missing on purpose.** No statement in this policy grants `s3:GetObject`. Anthropic can put, list and permanently remove transcripts through this role, but cannot read one.

**Key use.** A separate statement allows `kms:GenerateDataKey` and `kms:Decrypt` on the key only when `kms:ViaService` equals `s3.${AWS::Region}.${AWS::URLSuffix}`, meaning only through S3. The verify and review roles carry the same statement.